Plans changed midweek at a bike-share operator. An Owner had already generated a credential so the Claude Enterprise deployment could register its certificate authority (CA) automatically, but the developer now intends to supply certificates himself.

That credential is the MCP tunnel's setup token. Until it is revoked or expires, its holder can add or revoke a CA on the tunnel. When you use your own certificates (your own CA or your own server certificate) and the tunnel already has a setup token, deal with it before setting up the certificates. For each token:

1. Ask an Owner to revoke it under **Setup tokens** on the tunnel's page in claude.ai.
2. Print the CA fingerprint of each install, including stopped ones.
3. Have the Owner compare them with **Certificates** on that page, because revoking a token doesn't remove a CA it added.

Then set up the certificates, skipping the later revocation step.